**Projects in Claude Desktop: remembered model, Effort, and Thinking**

Projects on the user's computer began remembering their model in Claude Desktop v20.12914.0 (2026-12-31), for third-party (3P) deployments. The model picked in the message box on a project's page was kept for new work in that project, while other chats kept theirs. The same change stored the Effort and Thinking choices separately for each model.